Two co-founders of a small design studio each pay for Claude Pro. On December 27, 2026, one of them wants more capacity and considers moving up to Max. The other suggests putting both of them on a shared Team plan instead. Both want to keep the doubled holiday usage they currently have.

The two options are treated differently under the Holiday 2026 usage promotion, which makes usage go twice as far until January 3, 2027 at 4pm PT. Switching between Pro, Max and Ultra keeps the offer, so the move from Pro to Max is safe. Moving to a Team plan after December 21, 2026 at 10am PT may lose it. If the doubled usage matters to them, the co-founders can change among the individual plans now and hold the Team move until the promotion has ended.